Seeing every session of a paused agent on a self-hosted Claude Managed Agents server requires administrator rights; other users get a partial list. In Python, first retrieve the agent and rerun until its `status.type` reads `paused`, usually within 30 seconds. The session listing comes from `client.beta.sessions.list`, called with `agent_id` and `include_archived=True`.

```python
client = Anthropic()

agent_id = "agent_local_011CYm1BLqPXpQRk5khsSXrs"
agent = client.beta.agents.retrieve(agent_id)
print(agent.to_dict().get("status"))

for s in client.beta.sessions.list(agent_id=agent.id, include_archived=True):
    print(s.id, s.status)
```